A departing student worries that she will have to retype every court date and reconstruct months of client phone calls for her successor. The `/semester-handoff` skill in Anthropic's claude-for-legal legal-clinic plugin draws both from records the clinic already keeps through two other skills. `/deadlines` feeds the pending-deadlines section of each handoff memo, which is pulled from `deadlines.yaml`; the incoming student's first job is to confirm those dates are accurate and owned. `/client-comms-log` feeds the communications history summary, taken from the case's log at `client-comms/[case-id]/log.md`. The memo holds a three-line summary of that history, and the incoming student reads the full log.